Before pushing settings to a whole newsroom, Greta wants proof that her test laptop really reaches Claude through the company's Google Cloud project. Staff sign in with corporate Entra ID accounts, and the **Test connection** button does not test that credential kind.

In Claude Desktop on 3P with Google Cloud's Agent Platform (formerly Vertex AI), sending a message checks the connection with any credential kind:

1. In the in-app configuration window, click **Apply Changes**.
2. Click **Save & Restart**. If the changes are already saved, click **Relaunch now** instead.
3. If **Credential kind** is **Interactive sign-in** or **Workforce Identity**, click **Sign in with Google Cloud** after the app relaunches and complete the sign-in.
4. Send a message.

A reply from Claude confirms the connection. Greta uses **Workforce Identity**, so step 3 applies to her.